The `any` and `tool` types of `tool_choice` produce a Claude API 400 on eight models: Claude Fable 5.2, Claude Mythos 5.2, Claude Fable 5.1, Claude Mythos 5.1, Claude Opus 5.6, Claude Opus 5.5, Claude Sonnet 5.6 and Claude Sonnet 5.5. The accepted pattern names the desired tool in the prompt and sends the automatic type:

```json
"tool_choice": {"type": "auto"}
```

Adding `strict: true` yields arguments that are valid against the tool's schema. Structured outputs are the other available fix.